**Zoom Phone API: basic create, read, update and delete calls for devices?**

The Zoom Phone API handles these on two paths, according to the Phone reference in the Zoom plugin of Anthropic's knowledge-work-plugins repository. The collection path `/phone/devices` lists devices with GET and adds a device with POST. A single device is addressed by its ID at `/phone/devices/{deviceId}`, where GET reads its details, PATCH updates it and DELETE removes it. Each call has an operation ID, shown at the right:

```
GET    /phone/devices              listPhoneDevices
POST   /phone/devices              addPhoneDevice
GET    /phone/devices/{deviceId}   getADevice
PATCH  /phone/devices/{deviceId}   updateADevice
DELETE /phone/devices/{deviceId}   deleteADevice
```

All of these paths are relative to the base URL `https://api.zoom.us/v2`.